**Q: Which phrases trigger the Zoom plugin's OAuth reference skill?**

The `zoom-oauth` skill, part of the Zoom plugin for Claude in anthropics/knowledge-work-plugins, lists its trigger phrases under `triggers` in its front matter. General ones include "zoom oauth" and "zoom authentication". Several name a flow or technique: "server to server oauth", its short form "s2s oauth", "authorization code flow", "device authorization" and "pkce". Two concern tokens, namely "zoom access token" and "zoom refresh token". The failure-related triggers are "redirect uri mismatch" and three numbered errors, written as "oauth error 4709", "oauth error 4733" and "oauth error 4735".